**Finding vectors and token counts in a Voyage response**

The number of tokens a request consumed appears as `total_tokens` inside the `usage` object, and it was 10 in the two-text example from Anthropic's Claude Cookbooks embeddings guide:

```
"model": "voyage-2",
"usage": {
  "total_tokens": 10
}
```

The vectors sit in the `data` array, where every item pairs an `embedding` with an `index`. Alongside these are the `model` name and `"object": "list"`. Together the fields make up the JSON object returned by Voyage AI's HTTP embeddings API.